A working directory might hold a report in PDF form, a chart saved as an image, a Jupyter notebook and a text file of notes. An agent in Claude Managed Agents can take in all four with the same built-in tool, since each is a supported kind of file on the local filesystem. That tool is `read`, one of the eight in the prebuilt toolset `agent_toolset_20260401`.